On-demand compaction, the feature in which Claude summarizes a conversation when a request includes the `compaction` parameter, is available in beta on Claude Models on Google Cloud (Google managed). Access is through the Messages API. The supported models are Claude Fable 5.2, Mythos 5.2, Fable 5.1, Mythos 5.1, Fable 5, Mythos 5, Opus 5.6, Opus 5.5, Opus 5, Opus 4.8, Opus 4.7, Opus 4.6, Sonnet 5.6, Sonnet 5.5, Sonnet 5, Sonnet 4.6, and Haiku 5.5.